The Wonder plugin, a design tool listed in the Claude marketplace, makes three claims about what users can do with it. Its listing says that users can generate UI (user interface) from their own code, that they can sync designs and components, and that they can ship faster. These statements come from Wonder's listing, which describes a design canvas that Claude can read and write to.